Felix has inherited a nonprofit's website from a departed colleague who left no notes. Before changing anything, he wants a full picture of how the web address is set up: where it points, what redirects exist, who is listed as contact, and whether a move is in progress.

The Porkbun MCP server, the official plugin that exposes the Porkbun v3 API to AI agents, includes tools for reading domain configuration:

- `get_nameservers`
- `list_dns_records`
- `list_dnssec_records`
- `list_url_forwards`
- `list_glue_records`
- `list_transfers`
- `get_transfer_status`
- `get_ssl_bundle`
- `get_contacts`

For Felix's audit, `get_nameservers` and `list_dns_records` match the question of where the domain points, `list_url_forwards` the redirects, and `get_contacts` the listed people. `list_transfers` and `get_transfer_status` cover transfers. DNSSEC records, glue records and the SSL bundle each have their own tool too.